**Questions and answers for founders about Claude Startups**

*What is Claude Startups?*
It is Anthropic's program for founders building companies on Claude. The answers below reflect Anthropic's announcement of October 6, 2026.

*Why does a company that makes models work with startups?*
Anthropic says it expects most people to receive AI's benefits through the companies that build on top of models, not through the models alone. It gives this belief as the reason it created the program and says it makes close partnership with founders and developers central to its mission.

*Who was eligible to apply?*
Startups founded in the last five years or funded in the last two years. A week after the announcement, on October 13, 2026, Anthropic reported that the current cohort was full and that it was not accepting new applications at that time.

*How soon can an approved member start building?*
Right away. A $1,000 API credit is available as soon as a member is approved. It is a one-time credit, subject to Anthropic's Supplemental Credit Terms, and Anthropic suggests using it to wire up the API, test a few ideas and run early evals.

*Once something is built, how can Claude users find it?*
People who use Claude look for connectors and plugins in Claude Marketplace. A listing that has been approved puts the member's product in front of those people across Claude's apps. Claude Startups gives members hands-on help to build the listing and submit it for review.